Performance marketers and creative strategists who run paid social advertising on Meta's Facebook and Instagram are the intended users of a Claude marketplace plugin from Extuitive. The stated aim is to let them manage their ad accounts, launch campaigns and understand their ad creative inside a single conversation. Extuitive's name for this AI connector is Lena, and its page is found at claude.com/marketplace/plugins/extuitive.